A museum educator is designing a workshop for teenagers and has only half an idea. Issuing one instruction and collecting the output would not help, since he does not yet know what to ask for. He wants to trade ideas with an AI, argue over them, and then build the materials together.

Claude Academy's course "AI Fluency: Framework & Foundations" calls this Augmentation. Its lesson "Why do we need AI Fluency?" describes Augmentation as the mode where a person and an AI collaborate as partners in both creative thinking and task execution. That covers the two halves of the educator's work: shaping the workshop concept with the AI, then producing the handouts with it. It differs from Automation, in which the AI completes specific tasks from instructions, and from Agency, in which the person configures the AI to work independently.